**How do I get rid of a Claude Code scheduled task? And I figure my finished one-off task stays in the list forever unless I remove it?**

To delete a Claude Code cloud scheduled task (formerly a routine, in research preview), click it in the list at claude.ai/code/routines to open its detail page, open the menu next to its name, and select **Delete**.

Don't count on the one-off task staying indefinitely. If a scheduled task turns itself off, as happens after a one-off run (a single run at a specific future time), and it stays off for 30 days, the task may be deleted automatically.